**Q: I'm new to Claude Code subagents. Does a fork know what I've already discussed with Claude, or do I have to brief it all over again?**

You don't need to brief it. In Claude Code, a fork is a subagent that begins with the full conversation history, and its system prompt and tools are the same as the parent conversation's.

Any other subagent begins differently. A non-fork subagent gets a fresh context that holds the prompt passed to it, not your earlier messages. Its system prompt and tools come from its own definition file, and they are filtered for background runs.

That makes a fork the better choice when the task depends on so much background that a fresh subagent couldn't be useful without it.